Tomasz maintains a release-notes skill in Claude Code that pulls three pieces of live data before Claude starts writing. One morning he types `/release-notes` and gets an error with no draft at all. He had assumed one broken lookup would leave a single blank spot.

His skill uses dynamic context injection, the `` !`<command>` `` syntax that runs shell commands before the skill content is sent to Claude:

```markdown
- PR diff: !`gh pr diff`
- PR comments: !`gh pr view --comments`
- Changed files: !`gh pr diff --name-only`
```

In Claude Code, one failed injected command aborts the whole invocation, not just its own placeholder, and Claude never sees the skill content for that run. The abort reads `Shell command failed for pattern "..."`. Because the error message includes the command's output, Tomasz reads it to see what went wrong, fixes that command, and invokes the skill again.